A backend developer about to start the bulk translation of her company's service opens the starting instructions for the agents and finds them very brief. She suspects something is missing, and she also wants to compile after each file.

Nothing is missing. In Step 3 (Translate everything) of the Claude Code Migration Kit, the kickoff prompt, `prompts/04`, is deliberately short because by then the rulebook is the prompt. The rulebook is the document in which every translation decision that could go two ways has already been made once.

She should hold off on compiling, too. The compiler is not run during Step 3, since it grades everything in Step 4 (Compile). The exception is a target language whose typecheck is cheap, such as TypeScript or Go, where Step 4 dissolves into Step 3 and the typechecker runs inside every unit's loop.